Wildcards, port numbers and URL schemes have no place in the web filters of Claude Managed Agents. A developer who writes `*.example.com`, `example.com:443` or `https://example.com` should reduce each to `example.com`. Two variations are tolerated: capitalization, since hosts are compared case-insensitively, and a single slash at the end, which is disregarded. So `Example.com/` is treated like `example.com`. This plain-hostname format is required for entries of `allowed_domains` and `blocked_domains` on the `web_search` and `web_fetch` tools.